**I assumed every `no_verdict` line in the Claude Desktop diagnostic report means I need to fix my gateway. This one's reason starts with `server_unavailable_`. What should I change?**

This family of reasons points at the model provider behind your LLM gateway: it couldn't run the Auto mode review this time. The recommended step is to run the test again later, in a new session, since each session writes a given kind of line only once. If the line keeps coming back, share the report with your Anthropic representative. One reason is an exception. `server_unavailable_disabled` means the provider has turned the review off, and it calls for the same handling as `server_unsupported`, which is mainly to use a provider and model that run the review.